**My self-hosted Claude Managed Agents server is on Docker Compose, no kubectl. What's the way to list open workflow runs, and does the CPU architecture matter?**

Change to the directory that holds `docker-compose.yml` and run:

```bash
docker compose exec cma-server sh -ec '
  case "$(uname -m)" in x86_64) plat=linux_amd64 ;; aarch64) plat=linux_arm64 ;; esac
  exec "/opt/cma-server/bin/$plat/cma-server" sched -config /etc/cma-server/config.yaml runs'
```

Architecture determines the binary's path, and the command handles it: `x86_64` selects `linux_amd64`, and `aarch64` selects `linux_arm64`. The result lists the open runs of dynamic workflows (beta), meaning agent-written scripts running in the background, so you can find session IDs and run IDs.